Budget season pushed a city library system's replacement project back by a quarter. Until then, librarians will keep asking Claude about holds and branch hours through the original link, and the systems administrator wants to be sure it won't quietly break in the meantime.

That link is an MCP tunnel in Claude Enterprise whose page shows "This is a beta tunnel". It can't be upgraded in place, so it has to stay healthy until a new tunnel takes over. The thing to watch is its server certificate, which expires after 90 days. The administrator confirms that certificate renewal is actually running, on Helm or on Docker Compose depending on how the old tunnel was deployed. If a token or key leaks during the wait, the response steps for a research preview tunnel apply.